An update carrying new instructions, `enabled` and an environment for a Slack channel is refused over the environment, and afterward the instructions are unchanged too. The Claude Tag API, in beta and limited to Claude Enterprise organizations, saves nothing from a request in which it rejects one setting. When the environment involves a pool that an organization owner picks in claude.ai and that only some members may use, the refusal is `runner_pool_restricted`, named for the restricted runner pool. A version-control sync handles it by resending the instructions and `enabled`, then telling an owner about the mismatch.